**I already connected Drive and an MCP server in my Claude Desktop account. Doesn't that mean my Slack channel has them in Claude Tag too?**

It doesn't. Claude Tag's connectors, plugins, and skills are configured by an Owner or a Claude Tag admin and apply per scope (a channel, workspace, or organization). They are a separate set from the personal connectors, skills, or MCP servers you've set up in your own claude.ai or Claude Desktop account. Your personal connectors aren't part of the channel's configuration, and the reverse holds too: the channel's connectors won't show up among your personal connectors in claude.ai. Claude can use your personal connectors in a channel for your own tasks once you allow it, but that doesn't add them to the channel.